# Design note: the system prompt of a claims-adjuster agent on the Claude API

**Context.** The Claude Cookbook's Cost Optimization guide (August 9, 2026) starts from an unoptimized tool-using agent, written in Python, that adjudicates auto claims for the fictional Acme Insurance. This note records how its system prompt is laid out and how the prompt works with the tool descriptions.

**Layout.** The prompt opens with the role of Senior Adjuster and the working rules. After those comes the complete policy manual, pasted inline, with `=== UNDERWRITING MANUAL ===` above it and `=== END MANUAL ===` below it.

**Required and optional lookups.** The instructions sort the investigation tools into two groups:

| Group | What Claude is told to fetch | When |
|---|---|---|
| Mandatory | claim record, policy, policyholder's claim history, fraud-indicator score | on every claim, before deciding |
| Conditional | repair estimate, photos, additional documents | only when the decision turns on them |

**How a run ends.** The outcome is expressed as a tool call. The prompt directs Claude to conclude by calling exactly one of `approve_claim`, `deny_claim`, `route_to_supervisor` or `refer_to_siu`. The application's loop checks calls against a dict named `TERMINAL`, in which those four names map, in the same order, to APPROVE, DENY, SUPERVISOR and FRAUD.

**Telling the escalations apart.** The prompt says to decide claims within the adjuster's authority and to escalate only where the manual requires it. The thresholds appear in the tool descriptions. A fraud score in the 3-5 band, or a payment beyond the adjuster's authority, belongs to `route_to_supervisor`. A score of 6 or higher, or a mandatory trigger from the manual's Section 5.2, belongs to `refer_to_siu`, which files the referral to the insurer's fraud unit, the SIU.